**What a retrieved Workspace looks like in the Claude API**

Four identifiers, two timestamps, a name, a color, a type marker and three nested objects make up the example JSON for a Workspace fetched by ID. The identifiers are `id`, `compartment_id`, `external_key_id` and `user_profile_id`. The timestamps are `created_at` and `archived_at`. The plain values `name`, `display_color` and `type` sit beside the objects `tags`, `data_residency` and `inference_data_privacy`. These are the top-level fields shown in the example response of the Claude API's beta Get Workspace endpoint.